**Planning ticket for Anthropic Python SDK 1.x: where do I get the environment details?**

*I'm the ops person here and I don't write the application code. The developers will deal with the code changes. I assumed the migration guide is only for them.*

It has two items for you as well. Along with the breaking changes, the guide for the Anthropic Python SDK's 0.x to 1.x upgrade states the new minimum Python version and the upgrade command. You'll find it at `https://github.com/anthropics/anthropic-sdk-python/blob/main/MIGRATION.md`.

Compare that minimum version with the interpreter on your build machines and servers, then copy the upgrade command from the guide into your ticket. The developers can work from the same page, since it also lists every breaking change with before/after code.